**`169.254.169.254` and Claude apps gateway under Workload Identity**

`169.254.169.254` is the address of the metadata server, and a Claude apps gateway pod on a GKE cluster with Workload Identity has to reach it to get its credentials. An egress NetworkPolicy, a Kubernetes rule limiting outbound pod traffic, must not block that address on such a cluster. At boot the gateway logs a warning that the metadata endpoint is reachable and suggests adding an egress NetworkPolicy. Under Workload Identity the message is expected, since the pod depends on the endpoint.